**Getting managed devices to ask each user**

An admin may have switched off trust for bootstrap-delivered settings, exported a profile, and still see no consent prompt on managed devices. In Claude Desktop versions earlier than 20.10192.0, turning the setting off in the in-app configuration window produced a profile without the key, and devices that get `bootstrapUrl` from machine-scoped device management trust bootstrap values by default. The omitted key is `trustBootstrapDelivery`. The fix is a fresh export from the window in version 20.10192.0 or later, made after choosing **Ask each user**.